**Studying the Claude docs and confused: what exactly are the data handling statuses for adaptive thinking, and are there strings attached?**

There are two statuses, and only one carries a stated condition. Adaptive thinking is the Claude feature in which the model determines for each request whether to think and how much. For zero data retention, its status is "Eligible", with restrictions that apply to Covered Models. For HIPAA, its status is simply "Eligible". Both statuses apply to one endpoint, `/v1/messages`. When you write this down, keep the Covered Models restriction next to the zero data retention entry, since that eligibility is qualified and the restriction is part of it.